Claude Models on Google Cloud comes in two variants, and Claude Haiku 4.5 has a different ID in each: `claude-haiku-4-5-20251001` when Anthropic managed and `claude-haiku-4-5@20251001` when Google managed. Claude Haiku 5.5 is `claude-haiku-5-5` in both variants. Microsoft Foundry and Claude Platform on AWS follow the same pattern, with `claude-haiku-4-5` replaced by `claude-haiku-5-5` during migration.